**Timeline: TechStart Inc's gated hiring plan (sample data)**

`hiring_decision.md` is a sample report from the Claude Agent SDK chief of staff agent example, stored under `claude_agent_sdk/chief_of_staff_agent/output_reports/` in anthropics/claude-cookbooks. It weighs the budget impact of adding 3 senior engineers at the fictional TechStart Inc and concludes that the company should proceed in stages, with milestone gates. A gate is a checkpoint condition tied to a hire.

Four must-have conditions apply: July and August 2024 revenue growth above 12% month over month (MoM), an Engineering Manager hired by August 2024, a cash balance of at least $8M, and a completed stock refresh for critical engineers.

- **Phase 1, weeks 1-2, preparation:** finalize job descriptions and compensation, engage recruiting partners, build onboarding and begin Series B prep.
- **Phase 2, weeks 3-10, first hire:** target start August 15, 2024, focused on technical architecture. Gate: 15% MoM revenue growth continues.
- **Phase 3, weeks 11-14, second hire:** target start September 15, 2024, focused on features. Gate: Engineer #1 is fully productive.
- **Phase 4, weeks 15-18, third hire:** target start October 15, 2024, focused on code quality and tech debt. Gate: revenue exceeds $550K/month.

Financial metrics, such as runway always above 15 months, get a monthly review. Engineering metrics, such as 4+ major features per quarter, get a bi-weekly one.

Several conditions match mitigations from the report's risk analysis, which sorts risks into financial, operational and market groups and gives each an impact, a probability and a mitigation. The Engineering Manager hire addresses management bandwidth (MEDIUM, 60%), and the $8M floor addresses an economic downturn (CRITICAL, 30%). A dashboard then gives each group an overall level, priority actions and an owner: the CFO, the VPE, or the CEO/VPE.